A typical `clear_tool_uses_20250919` configuration for the Claude API sets three values. `trigger` is measured in input tokens and marks the context size past which clearing fires. `keep` counts tool uses and says how many of the most recent results survive. `clear_at_least` is the minimum number of input tokens removed per firing. The feature is a beta. These Python request arguments use 30,000 tokens, 4 tool uses and 10,000 tokens:

```python
betas=["context-management-2025-06-27"],
context_management={
    "edits": [{
        "type": "clear_tool_uses_20250919",
        "trigger": {"type": "input_tokens", "value": 30_000},
        "keep": {"type": "tool_uses", "value": 4},
        "clear_at_least": {"type": "input_tokens", "value": 10_000},
    }]
},
```